A data engineer at a logistics company is asked to build a dashboard of how the organization uses Claude. Before writing any Go, she wants a map of what she can pull and how many different call styles she has to support.

The Anthropic Go SDK groups this data, in beta, under `client.Beta.Organization.Analytics`. Its resources include `Summaries`, `Users`, `Apps.Chat.Projects`, `Projects`, `Connectors`, `Plugins`, `Skills`, `Artifacts`, `Usage`, `Cost`, `UsageReport`, `UserUsageReport` and `CostReport`.

Every one of these resources has a single method, `List`, which sends a GET request to a path under /v1/organizations/analytics/. For example, `client.Beta.Organization.Analytics.Skills.List` requests /v1/organizations/analytics/skills, and `client.Beta.Organization.Analytics.CostReport.List` requests /v1/organizations/analytics/cost_report. Each method takes a `context.Context` and its own params struct, so her loader is a series of read calls of the same shape.